# Reading Claude Tag's channel-check messages

Before Claude Tag replies in a Slack channel, it checks two things: whether the channel has guests, and whether it is shared across workspaces. The messages that come out of these checks resemble one another. Most are refusals, while one is only a notice on a reply that Claude still gives. Each has its own cause and its own fix, so an admin should compare the exact wording before changing anything. These reading notes prevent three common mistakes.

**The setting's name differs in the console.** The refusal that begins "Claude doesn't respond in channels that include guests" points to Advanced -> "Allow Claude to work in channels with guests". In the admin console, that setting carries the label **How should Claude work in channels with guests**. The person the message says can allow it is a claude.ai organization owner, which is a different role from a Slack admin.

**One message calls for a retry, not a settings change.**

> Couldn't check this channel just now. Please try again in a moment.

Here the guest check didn't finish, because the guest-policy lookup or the Slack membership check briefly failed. Claude declined so as not to post where a guest might see it. The configuration isn't at fault, and a second mention usually gets through.

**A shared-channel message can be right when the sidebar suggests otherwise.** On Slack Enterprise Grid, a channel created at the organization level, as opposed to inside one workspace, counts as shared across workspaces. That holds even if it shows up in a single workspace's sidebar and looks ordinary.